**Why pretty-printed JSON will not reproduce a logged entry**

Indentation, unsorted keys, or extra string escapes all change the bytes, so an ordinary JSON dump of an Access Transparency event may not match what the beta transparency log committed. A verifier working with the Claude Compliance API selects the leaf version's fields from the Activity Feed event without altering them, writes them with keys sorted, whitespace stripped and escaping kept minimal, and prepends the one-byte schema version to the UTF-8 output. Numbers never occur in that JSON. The serialization standard is RFC 8785 (JSON Canonicalization Scheme), and the finished byte string is called the leaf entry.